# Cost memo: estimating prompt caching for a nightly translation batch

**Scope.** A nightly job translates product listings with Claude Sonnet 5.6 through the Claude Messages API. Every request starts with the same 8,000-token glossary and style guide. Prompt caching lets the API reuse that prefix, with `cache_control` marking a breakpoint where the reusable part ends.

**Line items.** The estimate needs three rows:

| Row | Rate |
| --- | --- |
| Tokens written to the cache | Base input price plus 25 percent for the 5-minute TTL (time to live) |
| Tokens read from the cache | A fraction of the base input price, which differs by model |
| Uncached tokens, such as each listing | Regular input price |

One write of the glossary therefore costs as much as 10,000 ordinary input tokens. No row exists for breakpoints. Marking the glossary and the style guide separately adds no fee, since the bill follows the content that gets cached and read. A second mark only allows the two sections to be cached independently.

**Assumptions that can break the estimate.**

- *Timing at the start.* An entry can be read only after the first response has started. If the job fires 200 requests at once, they can't count on hits, so it should send one request, wait for the first response, and then release the rest.
- *Lifetime.* An entry lives 5 minutes unless the 1-hour duration is set. `ephemeral` is the sole cache type.
- *Length.* Claude Sonnet 5.6 caches prompts of 512 tokens or more. A shorter marked prompt runs uncached without raising an error, and the evidence is a 0 in both `cache_creation_input_tokens` and `cache_read_input_tokens`. The 8,000-token prefix is far above that floor.